Can a Claude agent session be traced from a Google Cloud offering? It can on one of them. A Managed Agents session traced with OpenTelemetry has a span (one recorded step) for each Sessions API request and a turn span for each agent turn. The Google Cloud offering where this is available, together with tracing of Messages API requests and on all models, is Claude Models on Google Cloud (Anthropic managed).